**Launch checklist: a Claude Managed Agents client with custom tools, in TypeScript**

Go through these items before real users depend on a client that answers custom tool calls, meaning calls to tools your own code executes, through the SDK's `client.beta` namespace.

- [ ] **The loop fits the workload.** Ask whether any call can need approval, and whether any can take over 325 seconds. One yes is enough to make the reference custom tool loop the right starting point.

- [ ] **Failures do not end the run.** The simpler streaming loop stops when a tool throws an error or a send fails. The reference loop retries failed sends, and it answers calls side by side.

- [ ] **The dependency is recent enough.** Confirm that `@anthropic-ai/sdk` is at 1.19.0 or above. No earlier release has permission policies on custom tools, and the reference loop needs this version.

- [ ] **Every tool survives a second run.** When the client process dies in the middle of a tool, the reference loop runs that tool again after the restart. Go through the tools one at a time and consider what two runs with the same input would do. A tool that posts a message or opens a ticket deserves particular attention.

- [ ] **Scripts cannot approve themselves.** A call evaluated as `ask` waits for a `user.tool_confirmation` event, and a script could send one for its own call using an API key, a Claude API access token or a self-hosted worker's cloud credentials. Keep these out of its reach. Where that is impossible, save the user's answer in your own record before sending it, and execute the `ask` call only if the saved answer permits it.